**I'm setting up Zoom Cobrowse, and my understanding is that the auth tokens should expire quickly instead of lasting a long time. Have I got that right?**

Yes. In the Zoom plugin for Claude, a partner-built plugin in the anthropics/knowledge-work-plugins repository, the Cobrowse SDK guide on JWT authentication lists "Issue short-lived tokens" among its guidelines. The tokens in question are the JWTs (JSON Web Tokens) that your server generates for Zoom Cobrowse from your SDK key and SDK secret. Give them a brief validity period when you issue them. For more on authorization, the guide points readers to two pages, "Authorization (official)" and "Get Started".